**Questions and answers: flagging and drafting in Claude for Financial Advisors**

Claude for Financial Advisors is Anthropic's suite of connectors, which give Claude access to a firm's providers, and skills, which apply that information to specific tasks.

**Which skill finds portfolios that have moved away from their targets?**
Portfolio rebalance review, part of the Claude for Financial Advisors plugin, flags drift and concentrated positions against a client's target allocation. It also writes a first-draft explanation, which the advisor would otherwise produce from scratch.

**Is there a connector that carries rebalancing data?**
Yes. SS&C Black Diamond brings rebalancing data into Claude, together with portfolio, performance and holdings data. With that information advisors can review their book, identify clients out of tolerance, surface tax loss harvesting opportunities, and generate client reports, tasks and rebalance sessions with their approval.

**What does Claude prepare for someone who is not yet a client?**
The Prospect intake skill arranges what a prospect shares into a summary, an analyst handoff and a what-to-expect memo, so that the basics are in place when the first meeting starts.

**How can client-facing wording be checked?**
The Compliance and AI policy skill screens client-facing language against the SEC Marketing Rule to flag potential issues. Using criteria configured by the user, it highlights content that may warrant additional compliance review. Compliance determinations remain subject to human review and approval.

**Does that skill help with documentation too?**
It assists firms in documenting review activities within the governance and recordkeeping processes that they already have. A self-guided AI-policy workflow is also included, which helps firms document their use of AI under SEC rules.